**My detailed reasoning recipe loses to a two-word instruction**

*I'm confused. My system prompt spells out exactly how Claude should debug a failing build, stage by stage. A teammate's prompt just says "think thoroughly" and seems to do better. Is that a fluke?*

Probably not. With current Claude models, including Claude 4.6 and later, a general instruction like "think thoroughly" often yields better reasoning than a plan that a person wrote out step by step. The cause is that Claude's own reasoning frequently goes beyond whatever sequence a human would have prescribed. This is a tendency rather than a guarantee, but general instructions are the better starting point. One wording caveat applies: Claude Opus 4.5 with thinking off is particularly sensitive to "think" and its variants, so try "consider" or "evaluate" there.